# Questions about combining thinking with a JSON schema on Claude Opus 5

These answers cover structured outputs on the Claude API with Claude Opus 5 (`claude-opus-5`). They hold equally for Claude Mythos Preview and any other model numbered 5.5 or lower. Structured outputs is the feature in which you supply a JSON schema for Claude's output, either for a JSON response or for a tool marked `strict: true`.

**What does the API do with the schema I send?**
It compiles the schema into a grammar and keeps that compiled grammar in a cache. Each distinct schema gets this treatment.

**If I use thinking, does Claude Opus 5 have to think in JSON?**
No. The grammar's state is reset from one section of the response to the next, so the schema places no constraint on the thinking. You don't need to add a field to the schema to make room for it.

**Why did my very first call take longer than the ones after it?**
A schema that you use for the first time has to be compiled, and that work adds latency to the request. Later requests with the same schema find the grammar already cached and run much faster.

**Do I have to turn the cache on?**
No, the caching of compiled grammars is automatic.

**How long does a compiled grammar stay available?**
It stays for 24 hours, counted from the last time it was used and not from the time it was compiled. A schema that a job sends every hour therefore remains cached. A schema that a job sends only on Mondays has left the cache by the following week.

**Can I rely on these answers for a model later than Claude 5.5?**
No. Those models have their own description of schema compilation.